# Approver's checklist: before typing `yes` on the Cloud Storage bucket plan

Use this list when approving a Terraform apply for a customer-owned storage bucket on Google Cloud. The feature belongs to Enterprise Frontier Safeguards, currently in beta, and the file is downloaded from the Claude Console.

**Does the plan mention a grant that "is tainted, so must be replaced."?**
Reject it, then check whether the grant exists in Google Cloud.
- It exists: run `terraform untaint` with the grant's address.
- It doesn't: run `terraform state rm` with the address, then apply again.

**Did the run stop with "Instance cannot be destroyed." or "organization_id differs from the value that Terraform's state keeps"?**
Compare the command with the first apply and pass those original values. If that first `organization_id` was itself a mistake, make no changes and reach your Anthropic account team.

**Is this a retry after Google Cloud refused something?**
Confirm the cause was cleared first.
- Refused grant to an Anthropic account or to Cloud Storage: the accounts have been allowed.
- Key or bucket refused by an organization policy: your other policies have been checked.

**Is this an update because Test setup or the activate request flagged an earlier setup template?**
Confirm each item in order:
1. Any new Anthropic accounts were added wherever you listed Anthropic's accounts.
2. The current file was downloaded through **Finish setup**, with the project ID entered, and it overwrote the old one in the existing folder.
3. `terraform init` ran, and the apply command carries the same values as before.
4. The plan succeeds and neither destroys nor replaces anything. Otherwise answer `no` and contact the account team.

Once an update is applied, allow 10 minutes before clicking **Test setup** or sending the Admin API activate request again.